**Beginner with the Anthropic Python SDK. When I pull our IP allowlist, what should I hold on to if I plan to change it afterwards?**

Hold on to both the ranges and the version. The read call in the IP allowlist Admin API (beta) is `retrieve()`:

```python
import anthropic

client = anthropic.Anthropic()
allowlist = client.beta.organization.ip_allowlist.retrieve()

ranges = allowlist.ip_ranges
version = allowlist.ip_ranges_version
```

`ip_ranges` holds the organization's IP ranges, and `ip_ranges_version` is a string that identifies this list. When you later call `client.beta.organization.ip_allowlist.update()`, both `ip_ranges` and `ip_ranges_version` are required. You pass the full set of ranges you want, built from what you read, together with the version from that read. A write replaces the whole list, so any range you leave out is removed.